Code that falls back to a placeholder answer when Claude takes too long needs to know which exception to catch. In the Anthropic Python SDK, that exception is `anthropic.APITimeoutError`. Because the SDK also retries timed-out Claude API requests as many times as `max_retries` allows, a caller that wants no repeat attempts after a timeout sets `max_retries=0`.

```python
try:
    response = client.with_options(timeout=5.0, max_retries=0).messages.create(
        model="claude-opus-5-6",
        max_tokens=1024,
        messages=[{"role": "user", "content": "Suggest a title."}],
    )
except anthropic.APITimeoutError:
    response = None
```